An inventory assistant for a bicycle shop runs with a system prompt about the shop's parts catalog and two tools for stock lookups. To condense long chats, the developer wrote a stripped-down helper that sends only the messages.

On-demand compaction, the beta Claude API feature that returns a summary when a request includes `"compaction": {"type": "summarize"}` and the `compact-2026-09-04` header, calls for something different. The compaction request should carry the same system prompt and the same tools as every other request in that conversation. The helper needs to pass along the catalog prompt and both tool definitions unchanged.

A mismatch has a cost on models with preserved thinking: it invalidates the thinking in any turns the app keeps. A conversation that never had a system prompt or tools simply sends neither.